**Asking before the risky step**

A developer building a site-migration assistant is happy for it to read files freely, but wants a confirmation before any shell command runs. Her first idea is a line in the prompt telling the agent to ask first.

Claude Managed Agents (beta) has a per-tool setting for this. Each entry in the `configs` array of the built-in toolset, `agent_toolset_20260401`, can set a `permission_policy`. The policy decides how that tool's calls are handled, in one of three ways: they run without confirmation, they require confirmation, or they go to the server, which evaluates each call.

She can give the `bash` entry a policy that requires confirmation and the `read` entry one that doesn't. The field's spelling depends on the SDK language: Java and PHP use `permissionPolicy`, while C# and Go use `PermissionPolicy`.